**Q: My teammate says we can re-enable idle cleanup seven days after any rollback of self-hosted Claude Managed Agents. We redeployed 0.17.0 without touching the backup. Is she right?**

No, the waiting period that she has in mind applies after restoring a database backup. Your case depends on the release instead. On 0.17.x or earlier, idle cleanup stays off until you upgrade again, however many days pass. Idle cleanup deletes a session's `/workspace` files after a set idle time, and on those releases it can delete files that you still need.

Keep `dispatcher.retentionDays` at `0` on Kubernetes, or `CMA_SANDBOX_WORKSPACE_KEEP=0` on Docker Compose, and watch disk space meanwhile. Before you put the limit back after the upgrade, copy any files that you want to keep.